**What goes back to the agent after a custom tool finishes, crashes or prints nothing**

Whatever happens inside a client-side tool, the Python reference loop for Claude Managed Agents (Python 3.11 or later, `anthropic` 2.19.0 or later) still replies to the session. Success sends the tool's text. An empty string is sent as `(no output)`. A raised exception is caught, sent as `Tool failed: {error}` and flagged with `is_error` set to True, and the loop carries on. All three outcomes use the `user.custom_tool_result` event, matched to its call by `custom_tool_use_id`. An empty result looks like this:

```python
{
    "type": "user.custom_tool_result",
    "custom_tool_use_id": call.id,
    "content": [{"type": "text", "text": "(no output)"}],
    "is_error": False,
}
```